A developer at an e-learning company maintains a nightly job that pulls the organization's security status into an internal dashboard through the Compliance API. An administrator is tidying up roles and plans to remove the developer's ability to see the Security posture page in claude.ai. The developer asks to keep **Can view**, believing the job depends on it.

The job does not depend on that setting. When the Compliance API answers a call, it does not check any member's access to the Security posture page. Settings such as **Can view** and **Can manage** govern what a member can do on the page in claude.ai.

The administrator can therefore decide the developer's page access on its own merits. A different action does affect the job: once the page is turned off, the Compliance API's Security posture endpoint returns 404 for the organization until the page is turned on.